# Decision guide: should you turn on console sign-in for Claude for Microsoft 365?

Turning on sign-in from the Claude add-in for Excel, PowerPoint, Word, and Outlook in the Enterprise Admin Console changes how members get credentials.

**Does the add-in already get gateway or Foundry credentials from Microsoft Entra ID or a bootstrap endpoint?**
Members who sign in to the organization stop using that setup. Set up Microsoft sign-in first if you can. If you can't, or if members use Excel, PowerPoint, or Word on the web, keep the current setup and leave sign-in off. Otherwise those members may need a token or key that doesn't renew.

**Do you qualify for Microsoft sign-in?**
This option applies when your Connection page uses Microsoft Entra ID to sign in to Foundry or a gateway. The add-in connects with the work account signed in to Office, uses the Entra app on that page, and renews the token itself. Only Microsoft's commercial cloud supports it. A Foundry Connection page must name the resource, tenant ID, and client ID.

**Where do members run Office?**
Microsoft sign-in is available only where Office itself signs in for the add-in. Don't count on it in Excel, PowerPoint, or Word on the web, or in Office versions lacking nested app authentication. Members there type a gateway token or Foundry key into the connection form, and it doesn't renew. If the gateway or Foundry resource takes only Microsoft Entra tokens, they have no lasting way to connect.

**What would you distribute?**
Gateway members need a gateway token and Foundry members a Foundry API key, unless Microsoft sign-in is set up and available. Vertex AI calls for a Google client ID and secret, and Bedrock calls for nothing. The add-in can't reuse Claude Desktop's helper script or its other sign-ins.